The clinical-trial-protocol skill (anthropics/healthcare GitHub repository) tells Claude to track progress in two ways. After each step, Claude updates the metadata file `waypoints/intervention_metadata.json`. It also shows the user progress indicators such as these:

```
Progress: 3/6 steps complete
Progress: 2/2 research steps complete
```

The skill additionally asks Claude to give clear feedback on what is happening.